**Q: Common Room plugin won't work without a calendar hooked up, right?**

It works without one. Connecting a calendar MCP server is the optional step when you set up the partner-built Common Room plugin from the anthropics/knowledge-work-plugins repository. What the calendar connector adds is automatic meeting lookup in call prep and weekly briefings, which are the `call-prep` and `weekly-prep-brief` skills. If no calendar is connected, both skills ask you for the meeting details instead. The connection you do need is the Common Room MCP server, which must be connected and authenticated in your Cowork settings.